At Farah's agency, feature work merges into `develop`, and only releases go to the default branch. She needs her pull requests aimed at `develop` on both a client's GitLab project and an internal GitHub one.

Claude Code's `/ship` command, which opens a pull request, reviews the change, and works on feedback, handles another base branch differently by host.

On GitLab, Bitbucket, and Azure DevOps (Claude Code v2.1.348 or later), Farah names the base branch each time she runs the command:

```
/ship origin/develop
```

On GitHub (v2.1.333 or later), she opens the pull request herself. She commits on a branch other than the default branch, runs `git push -u origin <branch>` in her shell, opens the pull request against `develop` on GitHub, and then types `/ship` at the Claude Code prompt.